**Q: Someone emailed me the text of a new rule. Can I paste it into the `reg-feed-watcher` skill, even though we have no paid subscription?**

You can. The skill, part of the regulatory-legal plugin in anthropics/claude-for-legal, calls this Tier 3, manual entry, and the path works regardless of subscription status. When you paste regulatory text or a summary instead of invoking a scheduled feed check, Claude is told to treat the pasted content as a single item. No feed pull is required. The item goes straight to Step 2, the classification step where it receives a materiality tier according to your configured threshold, and its source is recorded as "manual entry".